**The Memory Stores API: how the paths are laid out**

The Memory Stores API appears in the beta section of the Claude API reference on platform.claude.com. Every endpoint in it begins with the base path `/v1/memory_stores`, and together the endpoints work on three resources: memory stores, memories and memory versions.

A memory store is the top-level resource, and its collection is the base path itself. Sending POST to that path creates a memory store, and sending GET to it lists memory stores.

```
POST /v1/memory_stores    Create a Memory Store
GET  /v1/memory_stores    List Memory Stores
```

Memories sit one level down. Their paths are nested under a particular store, so each request carries the store's identifier, written in the reference as the placeholder `{memory_store_id}`, followed by the segment `memories`.

```
POST /v1/memory_stores/{memory_store_id}/memories    Create a Memory
GET  /v1/memory_stores/{memory_store_id}/memories    List Memories
```

These two pairs follow one pattern. On both collection paths, the HTTP method alone separates the two operations: POST adds a new item and GET lists the existing ones. The difference between the pairs is scope. Creating or listing stores needs no identifier in the path, while creating or listing memories always names the store to which the memories belong. A developer who remembers the base path and the `memories` segment can therefore rebuild all four of these beta endpoints.